**Q: No Python on the machine. Which install commands does m5-onboard use per OS?**

The m5-onboard skill in Anthropic's cwc-makers plugin tells Claude to use the host's native package manager:

```bash
# Windows
winget install -e --id Python.Python.3.13 --silent --accept-source-agreements --accept-package-agreements
# macOS
brew install python@3.13
# Debian/Ubuntu
sudo apt-get update && sudo apt-get install -y python3 python3-pip
# Fedora
sudo dnf install -y python3 python3-pip
# Arch
sudo pacman -S --noconfirm python python-pip
```

On Windows, close and reopen the terminal if `python` isn't found afterwards, because Windows updates PATH only in new shells. On macOS, Python 3 is usually already present at `/usr/bin/python3`, so the Homebrew command is for when it isn't. If Homebrew itself is missing, the skill tells Claude to install it only if the user confirms. The Linux commands may need a sudo password.